Despite its name, `subject_prefix` on a Claude API Workload Identity Federation rule has to equal the token's entire subject when the value has no trailing `*`. Use the field if the issuer, the service that mints the identity tokens, always writes the subject in the same format. The value should name your organization or project along with the branch or environment. GitHub Actions writes its subject in more than one format, which is a reason to match claims there instead.